**Q: My tool's function has detailed comments and clear variable names. Claude reads that code to work out how to call it, correct?**

It doesn't. For a user-defined tool on the Claude API, meaning a tool that you describe and your application runs, Claude never receives the implementation. It gets two things only: the schema you provided, and the result your application returned in a `tool_result` block.

Comments, variable names, SQL strings, and helper functions inside the implementation are not part of what reaches the model. If your tool queries an inventory table, Claude sees the schema describing the tool and whatever output you send back after running it. The query code stays in your application, where it executes after Claude's `tool_use` block arrives with the arguments.